**I assumed a late async result can hold anything a normal tool result holds, including `tool_reference` blocks. Is that right?**

Almost, and `tool_reference` is the exception. On the Claude Messages API, async tools use running results (a `tool_result` with `status: "running"`) and late results (further `tool_result` blocks sent afterward for the same call). Both follow the `content` rules that apply to any `tool_result` block, with one difference: neither may contain `tool_reference` blocks.

For a call that needs to return those blocks, skip the running result. Let the tool finish, then send the `tool_reference` blocks in one final result that is also the call's first result. In practice, that call is answered the ordinary way. You choose async handling per call, so other calls can still be answered with a running result.